**How a Remote Control thread differs from a cloud thread in Claude Code Projects**

A Remote Control thread, meaning a Claude Code project thread that runs on your computer, differs from a cloud thread in these ways:

- It works with that machine's files, tools, MCP servers, and Claude Code settings, including hooks and permission rules, instead of the project's cloud environment.
- It starts with the project's instructions but without the project's memory files loaded.
- It runs only while that computer is awake with Remote Control turned on.

Projects are in public beta on Pro, Max, Ultra, Team, and Enterprise plans.